# Decision guide: sharing a Claude Tag channel through Slack Connect

Slack Connect lets a channel be shared with another company. Once Claude Tag is turned on in such a channel, Claude can use the connector credentials it has there for anyone it answers, and that includes the other company's people. The table shows which credentials those are. A bundle is a group of access that an admin applies together.

| Origin of the credential | Available in the shared channel? |
| :- | :- |
| Bundle attached directly to the channel | Yes |
| Bundle attached directly before the channel was shared | Yes |
| Bundle attached specifically for Slack Connect channels | Yes |
| Inherited from the workspace | No |
| Inherited from the **Slack** page | No |
| A member's personal connectors | No |

**If the channel already has bundles,** review them before sharing. Check the channel's **Claude's access** table and remove the channel from each bundle that shouldn't be used for the other company's people. Sharing doesn't drop older attachments.

**If the partner work needs a credential that is applied only to the workspace or all of Slack,** inheritance won't supply it, and a member's personal connector can't fill the gap. It can come from a bundle attached directly to the channel or one attached for Slack Connect channels, and outsiders' requests can then use it.

**If the plan is to do the work in one channel and have Claude post into another,** the channel where the request is made sets the access and instructions that Claude works with; the target channel's don't apply. A private channel can't serve as the origin, because Claude posts nowhere else from it. It can't serve as the destination either, because nothing asked elsewhere makes Claude post into a private channel.